Each time a museum kiosk vendor ships a new exhibit, an agent writes and tests the touchscreen code. Omar must tell his manager what moving from Claude Opus 5.5 to the frontier model would change if the thinking level stayed the same.

One of Anthropic's measurements holds effort, the per-request setting that trades cost for intelligence, at `medium` for both models. On its internal agentic-coding benchmark, Opus 5.5, for which `medium` is the default, scored 86.6% at $0.84 USD per attempt. Claude Fable 5.2 scored 88.9% at $1.34 USD per attempt, a result from a single run.

Both prices are per attempt, and failed attempts are billed too, so Omar should convert his own trial into cost per completed task. Fable 5.2 also has data retention requirements, which he should check before trying it.